**Response shape of the local session messages endpoint?**

*Writing types for the Claude Compliance API. What comes back from `/v1/compliance/apps/sessions/local/{session_id}/messages`?*

This Claude Enterprise endpoint returns three top-level fields:

* `session`: an envelope describing the session. Its `type` is `compliance_local_session`, and it carries `id`, `organization_uuid`, `workspace_id`, `user`, `product_surface`, `created_at`, `updated_at`, and `tags`.
* `data`: the paginated array of transcript records, each with `type` `compliance_local_session_message`.
* `next_page`: the pagination cursor, which is `null` once you reach the end.

Session metadata thus arrives next to the messages. The `product_surface` value identifies the originating product, for example `cowork` or `claude_code`, and `tags` holds user-set labels such as `{"cost_code": "CC-4410"}`. Have your types ignore unexpected fields and pass through unrecognized `product_surface` values.